Being able to call an endpoint from a HIPAA-enabled organization does not make the endpoint HIPAA eligible. One Claude API service shows this: such organizations can use it, yet protected health information (PHI) must be kept out of the data sent to it. It stores end-customer metadata, without prompts or Claude's outputs, under standard retention policy until the record is deleted by you, and zero data retention (ZDR) does not cover it. This is the user profiles API, `/v1/user_profiles`.